`tool.input` is a content attribute on the `agent.tool_execution` span that the Claude for M365 add-in sends to a custom OpenTelemetry collector. It holds the serialized tool input, truncated to the attribute size cap. For `web_search` and `tool_search_tool_bm25` it holds the `query`. For `web_fetch` it holds `url_host` and the full `url` with any query string, but without a user name, a password or the part after `#`; the values of seven specific query parameters become `REDACTED`. Text that is not an `http` or `https` address gives no `url`, and `url_host` is `unknown`. Web fetch and tool search run only with a Claude account sign-in.